Marco, a purchasing assistant at a company on a Claude Enterprise plan, asks Claude Cowork to check an order on a supplier's portal. He is signed in to that portal in his everyday browser, yet the page that opens in the Claude side panel asks for a username and password.

He is looking at the Cowork built-in browser, Claude's own browser inside the desktop app. It is kept separate from the browsers people use themselves, so Claude doesn't see Marco's logins unless he chooses to import them.

Importing his logins is one way forward. The other, if his organization has enabled it, is Claude in Chrome, the extension that lets Claude work in his own Chrome browser with the accounts he is already signed in to.